**Which Gemini MCP tool names relate to market data? I want to know what's exposed for prices, candles and the order book.**

Among the tools listed for the Gemini MCP plugin in the Claude plugin marketplace, these nine deal with the Gemini exchange's market data:

```
gemini_list_prices
gemini_list_symbols
gemini_get_symbol_details
gemini_get_ticker
gemini_get_ticker_v1
gemini_get_order_book
gemini_list_candles
gemini_list_derivative_candles
gemini_list_market_trades
```

Tickers have two tools, `gemini_get_ticker` and `gemini_get_ticker_v1`. Candles also have two, with `gemini_list_derivative_candles` named separately from `gemini_list_candles`. These tools line up with what the listing promises: real-time access to live prices, tickers, order books, candles and trade history across spot and derivatives markets.